# A File-by-File Reference to the On-Call Kit

The On-Call Kit (anthropics/oncall-kit) has Claude investigate alerts in a Slack incident channel, directed by *skills*, which are markdown instruction files covering one job each. Five other files support them.

**`STACK.md`** is generated, and it maps abstract capabilities (metrics source, log store, pager, code host) to connected tools. One mapping line, such as "metrics" to "Grafana", is a *capability binding*. Because skills mention capabilities and no vendors, moving from PagerDuty to Opsgenie or from Datadog to Grafana changes no skill.

**`TAG-SETUP.md`** covers the MCP connections. MCP is the connector protocol Claude uses to reach tools like the metrics source or pager, and the Claude org Owner is the person who attaches these connections.

**`ONCALL.md`** sorts urgency into two tiers: pages, which wake a human now, and morning log lines, which wait for the daily summary. Its health signals, together with the open incident records, also ground on-demand answers to questions like "safe to merge?". Standing status is separate and opt-in. The `weather` routine updates one linkable page each cycle, posts in the channel only on event gates, and diffs against the last post the channel really received.

**`lessons.md`** is consulted during diagnosis. Under the `triage` skill, Claude classifies the symptom, loads the matching reference file, looks in `lessons.md` for known causes and posts a diagnosis with evidence links. If the on-call human offers a rival hypothesis, Claude checks it against the data and reports either outcome.

**`test-fixtures/RUNBOOK.md`** contains one instruction to paste into Claude Code inside a clone of the repository. It runs the full setup on a fictional 48-incident history in roughly 10 minutes without connections or admin work. The fixture is also the kit's regression test: edit a skill, re-run, diff against the answer key.